**Path-spelled `cp` and `mv` in Claude Code**

`/bin/cp` is an example of the `cp` command spelled by a path instead of by its bare name. Claude Code 2.1.321 changed how it treats `cp` and `mv` written this way. They now get the same path checks that Claude Code applies to plain `cp` and `mv`, so `/bin/cp` is checked just as `cp` is.